To send each person's email address to Claude at single sign-on, OneLogin needs one mapped attribute: Field name `email`, Value `Email`. The value refers to the Email field that OneLogin holds for that person. Organizations that also use SCIM provisioning, which is limited to Enterprise plans and eligible Console organizations, have to point SCIM at that identical field. The SAML mapping itself is added in the Parameters tab of the Claude app in OneLogin.